**How do I add a Slack channel entry for ClaudeTag in Go, and then see all the ones my organization has?**

Both operations are on the beta service `client.Beta.Organization.ClaudeTag.SlackChannels` in the Anthropic Go SDK, and they share one path, /v1/organizations/claude_tag/slack_channels. `New` sends POST to it and returns `*anthropic.BetaClaudeTagSlackChannel`. `List` sends GET to it and returns `*pagination.PageCursor[anthropic.BetaClaudeTagSlackChannel]`, a cursor-paginated page of the same channel type.

```go
var newParams anthropic.BetaOrganizationClaudeTagSlackChannelNewParams
// fill in newParams here
channel, err := client.Beta.Organization.ClaudeTag.SlackChannels.New(ctx, newParams)

var listParams anthropic.BetaOrganizationClaudeTagSlackChannelListParams
page, err := client.Beta.Organization.ClaudeTag.SlackChannels.List(ctx, listParams)
```

Neither method has an ID argument. Each takes a context and its own params type, and each also returns an `error`.